A deputy general counsel added the document storage connection to a settings file herself, so she is puzzled that the setup shows a hollow circle beside it and no check mark.

That result follows a rule in the cold-start-interview skill of the ai-governance-legal plugin, in Anthropic's claude-for-legal repository. When probing integrations, the skill tells Claude to report ✓ only if an MCP tool call to the connector actually succeeded. A connector that is configured but untested is marked ⚪, together with a one-line how-to for confirming it.

The skill forbids reporting ✓ from `.mcp.json` declarations alone. Its reason is that doing so "misleads users into thinking something is wired up when it isn't." The ⚪ means her connector is configured but untested, and the one-line how-to tells her how to confirm it.